A chess-coaching app explains each move in a paragraph, and players dislike staring at an empty panel until the whole paragraph lands. The developer wants the words to appear as they are written and wonders whether choosing `claude-opus-5-5` over `claude-haiku-5-5` would get a non-beta version of that capability.

The feature is event deltas in Claude Managed Agents, which deliver a live preview of the agent's response text while the model is still generating it. Switching models does not change its status, because event deltas are in beta on every model. They are also in beta on all four platforms that offer them: the Claude API, Amazon Bedrock, Claude Platform on AWS, and Claude Models on Google Cloud (Anthropic managed).

The app's requests need the beta header `managed-agents-2026-04-01`. With that in place, the app adds `event_deltas[]=agent.message` to the stream URL to opt that connection in.